**I know to drop `system` and `tools` on follow-up turns of a Claude message thread. When I rebuild a lost thread, do I drop them there as well?**

Put them back in. The rule in message threads (a Messages API beta) follows the request type. Any request with `"thread": {"type": "create"}` carries `system` and `tools`, and a replay, which resends the full conversation after a `thread_not_found` error, is a create request. Any request with `"type": "continue"` must leave both out. Including either one on a continue request returns a 400, and setting it to `null` counts as including it. If your serializer writes `null` for unset values, have it remove those two keys entirely from continue bodies.